**Diagnosing an organization policy that will not load in Claude Code**

Two messages from Claude Code 2.1.261, released September 4, 2026, help when organization settings fail to arrive. If a Claude apps gateway answers the managed settings load with a 403, whether at startup or following `/login`, the user is told that Claude Code may not be enabled for the organization, where earlier versions recommended signing in again. To see the reason for a failed policy load, such as a proxy that does not pass the endpoint through, run `/status` or `claude doctor` and read the "Organization policy" line.